An organization whose Claude Desktop deployment uses an inference provider on Amazon Bedrock, Google Cloud, or Microsoft Foundry keeps sending model requests to that provider even when admins manage the app from the web. Configuration reaches users individually, with every person's app receiving its settings upon sign-in. This is how Anthropic, on September 8, 2026, said things work under its optional beta tool, the Enterprise Admin Console.